# Five assumptions that trip up operators of self-hosted Claude Managed Agents

**"An idle subagent frees its slot."** It doesn't. A subagent thread counts toward `limits.max_live_subagent_threads` (`CMA_LIMITS__MAX_LIVE_SUBAGENT_THREADS`) until it is archived or terminated. A session holding 25 threads, the default, can't gain another subagent even if most of them are idle. The setting accepts values from 1 to 4000.

**"Workflow agents use up the subagent allowance."** Agents started by dynamic workflow runs have their own caps and stay outside that count. `workflows.max_live_threads` (default `128`) limits how many agents all of one session's runs have at once, and `workflows.max_live_threads_per_run` (default `64`) does the same for one run.

**"Disabling workflows only blocks workflow runs."** Workflows are enabled by default through `workflows.enabled: true`. With `false`, agents can't start runs, and any agent that has workflows can't start sessions either. Check which agents have workflows before you change it.

**"`limits.stream_idle_timeout` keeps a client's stream open."** That setting covers a model call whose response has gone silent. A client's event stream is governed by `limits.event_stream_idle_timeout` (`CMA_LIMITS__EVENT_STREAM_IDLE_TIMEOUT`): after `10m` with no event, by default, the server closes the stream. Setting it to zero isn't allowed, because the value has to be greater than zero.

**"Every Files API store is configured with a bucket."** The keys differ by backend. `gcs` takes a bucket name in `files.store.gcs.bucket`. `azure` takes `files.store.azure.account` for the storage account and `files.store.azure.container` for a container within it. `directory` takes `files.store.directory.path`, which has to name an existing directory.